A student named Tomás is learning how his team's build scripts work, and he wants to read changes and commands before Claude Code carries them out. A classmate told him to use "default," yet the VS Code extension shows him an option called Manual, and he wonders whether he is missing something.

The two names refer to the same permission mode, one of the settings that control how Claude Code approves tool calls. The `default` mode prompts before most edits, shell commands, and network requests. The CLI, the VS Code and JetBrains extensions, and the desktop app all label it Manual, and Claude Code accepts `manual` as an alias. Tomás can select Manual in VS Code. It asks before most such actions but not all of them: a built-in set of read-only commands, for example, runs without approval.